Claude for Legal plugins mark citations with `[verify]`, meaning unverified, when no research tool is connected. The reason given in Anthropic's QUICKSTART.md is that without such a tool every cite comes from training data rather than a current database. The connection method depends on the app. In Claude Cowork, the user opens Settings → Connectors and adds CourtListener. In Claude Code, the plugin's config already lists the research MCP, its connection to the research tool, and the user is prompted to authorize it the first time a skill needs it.